A screen recording for a bike-share operator's onboarding video shows a terminal for two seconds, and the setup token for the company's Claude Enterprise MCP tunnel is readable in it. Nobody knows whether a viewer copied it, so the engineer wonders if any action is needed.

Action is needed. The MCP tunnel leak response applies when a connect token or a setup token is found where others can read it, and also when someone is merely suspected of copying one. Its standard steps cover one kind of exposed token: an Owner revokes it, then the engineer and the Owner check the tunnel's certificates and tokens. The final step, deploying new connect tokens, applies only when a connect token leaked, so this team skips it. If both kinds of token, or anything else such as a host, could be exposed, the team checks when to respond to a compromise.